**Do the tests in `e2e-tests/` of claude-agent-sdk-python run against a mock, or the real thing?**

They run against the real thing. In the anthropics/claude-agent-sdk-python GitHub repository, home of the Claude Agent SDK for Python, the `e2e-tests/` directory holds end-to-end tests that call the actual Claude API. Their purpose is to verify real-world functionality, so they depend on a live service. Running them needs a valid Anthropic API key in `ANTHROPIC_API_KEY`, and the calls incur costs under your Anthropic pricing plan. The directory's README holds new tests to the same standard, asking that they verify actual tool execution and not just mocked responses.